**`anthropic::platforms::bedrock` versus `bedrock_mantle` in Rust**

`anthropic::platforms::bedrock` is the module of the Claude API Rust SDK to use for models that Amazon Bedrock offers only on `bedrock-runtime`. Claude Opus 5.6 is such a model. The crate also has a `bedrock_mantle` module for Bedrock, but it is not the right choice for those models. Setup for the `bedrock` module is shown in the crate's `src/platforms/bedrock/mod.rs`.